**Troubleshooting: Claude's Google connectors and editing pane**

These entries cover Claude's Gmail, Google Calendar, and Google Drive connectors, plus the pane beside the chat where Claude edits Google Docs, Sheets, and Slides live.

**Symptom: "Please try again. You may need to reconnect with your Google Drive account."**
Open the Google connector to view its details, click "Disconnect," and click "Disconnect" again in the confirmation message. The next time you use a Google Workspace feature in a chat, you are sent to Google to authenticate again. If that doesn't help, visit myaccount.google.com/connections, search for the Claude connection, open its settings, and choose "Delete all connections."

**Symptom: "Access blocked: your institution's admin needs to review Claude for Google Drive."**
Your organization uses Google Workspace, and its admin may need to mark Claude as a trusted application. The admin opens Security > Access and data control > API controls > Manage third-party app access, clicks "Add app," selects "OAuth App Name," searches for "Claude," and sets it as "Trusted." Google's policy takes approximately 15 minutes to propagate, so wait before connecting again.

**Symptom: the pane asks you to sign in to Google although the connector is connected.**
The connector is what lets Claude change the file, while the pane needs a Google session of its own to display it. Sign in with the Google account you connected to Claude.

**Symptom: no pane appears.**
Live editing in the pane works on Claude on the web in Chrome, and on Claude Desktop with the built-in browser turned on. Anywhere else, select "Open in Google" on the file card.